**Two of our MCP tunnels both say "Use connect tokens for this tunnel". Same upgrade for both?**

Not necessarily, because that message (or a **Beta token**) appears for two different starting points in Claude Enterprise. A tunnel still on a `3.0.0-alpha` chart release follows the separate alpha-release upgrade. A tunnel on release 3.0.0 or later that was upgraded from alpha keeps showing those signs, yet it uses the ordinary upgrade to a new release. Find out which release each one runs, and go through the research-preview upgrade checks first.

The ordinary upgrade also serves one other case: release 3.0.0 or later whose page shows a **Connect tokens** section with no **Beta** badge and no **Beta token**.